**Dropping leftover databases when Postgres runs in Compose**

*How do I delete the extra databases that self-hosted Claude Managed Agents backup work leaves in my Docker Compose stack? I've never run SQL against it.*

Go through the `postgres` container. After a backup test, remove the temporary `_restored` database:

```bash
docker compose exec -T postgres sh -c 'psql -U "$POSTGRES_USER" -d postgres -c "DROP DATABASE ${POSTGRES_DB}_restored"'
```

After a restore, the same command removes the `_upgraded` database. Run it in the old Compose directory:

```bash
docker compose exec -T postgres sh -c 'psql -U "$POSTGRES_USER" -d postgres -c "DROP DATABASE ${POSTGRES_DB}_upgraded"'
```

Treat the second command with more care. The `_upgraded` database holds what clients wrote between the backup and the restore, and dropping it loses those records permanently. Wait until you're sure that they aren't needed.